**A warehouse assistant on Amazon Bedrock**

A logistics company runs a shift-long inventory assistant using Claude through Amazon Bedrock. Staff dislike the freeze that occurs whenever its home-built summarizer trims the chat, so the developer wants summarizing to happen out of sight.

Background compaction does this: a summary request runs while staff keep chatting, and the returned block later replaces the messages it covered. On Amazon Bedrock it's a beta of the Messages API, requiring `compact-2026-09-04`, and eleven models support it:

- Claude Fable 5.1 and Claude Fable 5
- Claude Mythos 5.1 and Claude Mythos 5
- Claude Opus 5.5, 5, 4.8 and 4.7
- Claude Sonnet 5.5 and Claude Sonnet 5
- Claude Haiku 5.5

Claude Opus 5.6, Opus 4.6, Sonnet 5.6 and Sonnet 4.6 are missing from this list. The developer shouldn't confuse it with the separate list for Amazon Bedrock (bedrock-runtime), which includes those four.